When an existing Claude Console organization has an outdated tax number, or none at all, the fix starts with logging in to the API Console account. From there, go to the Organization page and either type in a new tax or VAT ID or edit the one already recorded. The last step is clicking the button labeled "Save changes", which finishes the update.